**`evaluation_results_level_two.json`: aggregate metrics for Summary Indexing**

`evaluation/json_results/evaluation_results_level_two.json` stores the overall scores of the Level 2 pipeline in the Claude Cookbook guide to retrieval augmented generation (RAG), published July 2, 2024. It contains a `name` label set to "Summary Indexing" plus five numbers: average precision, recall, F1, Mean Reciprocal Rank (MRR) and end-to-end accuracy. Python's `json.dump` writes it with two-space indentation:

```python
with open("evaluation/json_results/evaluation_results_level_two.json", "w") as f:
    json.dump(
        {
            "name": "Summary Indexing",
            "average_precision": avg_precision,
            "average_recall": avg_recall,
            "average_f1": f1,
            "average_mrr": avg_mrr,
            "end_to_end_accuracy": e2e_accuracy,
        },
        f,
        indent=2,
    )
```